A computer science student building a class project on Zoom runs a workflow in Claude that talks about live connections he never set up. He worries that he has to stop, and he can't tell which connection would even apply.

The Zoom Plugin for Claude, in Anthropic's knowledge-work-plugins repository, addresses both worries in its CONNECTORS.md file. Connectors are the plugin's bundled Zoom MCP servers, which provide live tool access. The file says that if a command or skill mentions connectors and none are connected, work should continue in standalone mode using the reference docs. Standalone mode is the one in which Claude uses the Zoom skills and reference material bundled with the plugin.

For his second question, CONNECTORS.md says that anyone unsure which connector is relevant should start with `/setup-zoom-mcp`. He can keep working now and run that workflow when he wants to sort out connectors.